**All the capability available, or the lightest touch**

When a Claude Sonnet 5 workload needs every bit of capability and token spending may run unconstrained, the effort parameter's top value, `max`, is the match. The reverse situation is a brief, tightly bounded task, or a workload where latency matters and intelligence is not the sensitive factor. That setting comes with a warning: give it a moderately complex task and the model may think too little. Its name is `low`.